Moving a web fetch configuration from the Claude Messages API to an agent means dropping some settings. A `max_uses` limit and `citations` have no counterpart there, and `cache_control` is unavailable as well. `max_content_tokens` carries over, and so do domain lists, provided their entries contain no paths; both are placed on the agent toolset's `web_fetch` entry. No step is needed to switch fetching on, since adding the toolset enables it by default in Managed Agents.